Forty turns into a text adventure game, each player move ships the whole story back to the API along with the narrator's instructions. The developer wants to send just the latest move.

A continue request on a message thread does that. Message threads are a Claude Messages API beta in which the server briefly holds the conversation under a response `id`. After a create request has started the thread, the Python call for each later turn is:

```python
reply = client.beta.messages.create(
    model="claude-opus-5-6", max_tokens=16000, cache_control={"type": "ephemeral"},
    messages=new_messages,
    thread={"type": "continue", "previous_message_id": previous_id},
    betas=["message-threads-2026-08-12"],
)
```

`new_messages` holds only what was added since the previous response, and `previous_id` is the latest response's `id`, which can be continued once. The narrator's `system` prompt and any `tools` stay out of this request. Sending either one, even as `null`, returns a 400.